**Quick check: on a Playground plugin code map, a solid blue line is data passing and a dashed green one is a function call, right?**

Right on both counts. In the code map template of the playground skill, from Anthropic's claude-plugins-official repository, `data-flow` connections are solid blue (#3b82f6) lines used for request/response and data passing. `tool-call` connections are green (#10b981) dashed lines with a 6,3 pattern, used for function calls and API invocations. A third style you are likely to meet is `event`: red (#ef4444) lines with a short 4,4 dash, used for async events and pub/sub. Each of the three has its own combination of color and line style.